The Alteryx plugin for Claude, listed in the marketplace on claude.com, comes with two connections. The first, named "Alteryx", connects to us1.alteryxcloud.com. The second, named "Alteryx Local", runs on the user's own computer. Both appear among the items the marketplace listing shows under "What's included" for the plugin.